An agent that relies on package managers and MCP servers can still work in a cloud environment with limited network access. In Claude Managed Agents (beta), the Anthropic Java SDK expresses that combination by switching on both allowances in a limited-network object:

```java
BetaLimitedNetworkParams.builder()
    .allowPackageManagers(true)
    .allowMcpServers(true)
    .build()
```

That value is handed to `BetaCloudConfigParams.builder().networking(...)`, the method that determines networking for the environment, and the cloud config then goes into the environment's create request.